Edit, start, start, test, stop is the rhythm for keeping a single Docker Compose host serving while its Claude Enterprise MCP tunnel changes. The edit goes into `config/`. The two starts bring up a second project's `mcp-proxy` and then its `tunnel-client`. The test consists of tool calls made from Claude, and the stop retires the original project. Stay in the same shell throughout, working from the deployment directory of the install. New images are handled earlier, by "Upgrade to a new release". Together these five steps make up the no-gap change.